A contractor brought in to build an irrigation-scheduling agent for an orchard cooperative is told that it will run on the co-op's own machines. She's also told that "we were approved months ago", yet she can't find where to begin.

Self-hosted Claude Managed Agents isn't open by default: it requires access. What she does depends on where the co-op stands. If a Claude Console organization that she belongs to already has access, she signs in to the Claude Console at https://platform.claude.com and switches to that organization. If no such organization exists, the co-op requests access by contacting its Anthropic account team. After that, calling the API needs a running server, its address, a way to authenticate, and the latest version of the `ant` CLI.